No-shows fell by up to 60% at some healthcare clinics that manage scheduling, reminders and patient follow-ups through Vambe's Claude-powered agents. Healthcare is one of several sectors in the Claude Platform case study on Vambe. In education, agents help prospective students with financial aid queries, enrollment and finding programs. Retailers and e-commerce sellers get real-time order assistance and personalized recommendations. Automotive dealerships qualify leads and walk buyers through choosing a vehicle, financing it and booking a test drive, all within WhatsApp.